**`type: "mcp_tool"` and `type: "prompt"` (Claude Code hooks)**

`type: "mcp_tool"` marks an MCP tool hook, a handler that calls a tool on an MCP server you have configured. `type: "prompt"` marks a prompt hook, a handler that sends a prompt to a Claude model for single-turn evaluation and gets the decision back as JSON. They are two of the five Claude Code handler types, alongside `"command"`, `"http"` and `"agent"`.